The Cucumber Studio MCP server, a Model Context Protocol plugin in the Claude marketplace, has two tools for projects and three for scenarios. The project pair is `cucumberstudio_list_projects` and `cucumberstudio_get_project`. Scenarios on Cucumber Studio's testing platform are covered by `cucumberstudio_list_scenarios`, `cucumberstudio_get_scenario` and `cucumberstudio_find_scenarios_by_tags`.